When sign-in fails for a work or school Microsoft account in Claude, the cause can sit in the browser, the account, or the organization. Ad blockers and privacy extensions might block authentication popups, so disabling them, switching browsers, or clearing cookies and cache can help. The account needs an active Microsoft 365 license and must go through "Work or school account," since "Personal account" won't accept it. The organization must have granted tenant-wide consent, and its IT team may need to approve third-party app access. These are the checks for Microsoft 365 connector authentication problems.